**Claude Tag in healthcare workspaces**

Claude Tag, in beta as of September 2026, brings Claude into Slack as a teammate. A person mentions @Claude in a channel, and Claude reads the thread, works with whatever tools have been connected, completes the task, and reports the result. Two further properties suit it to ongoing work. It remembers what happens in each channel, so a long-running effort does not have to be explained again. It can also watch a channel and step in without being mentioned, provided the team allows that.

Its view of Slack is bounded. Claude Tag does not read the whole of Slack; it sees what a member of the workspace would see. Public channels are readable and can be searched by keyword. A private channel stays closed to it unless it has been invited in.

On September 14, 2026, Anthropic published "How healthcare organizations use Claude Tag," an article about three companies building human-agent teams with the product: Insight Health, Tennr, and Medallion. The uses it described were triaging production alerts, maintaining internal tools, and answering questions about payer rules.

One condition framed all of that work. When the article appeared, Claude Tag was not yet covered by Anthropic's Business Associate Agreement (BAA). The several healthcare organizations using it ran it in channels, and with connectors, that never touch protected health information (PHI). The visibility rule matters here, because a private channel that has not invited Claude Tag is outside what it can read.